**`Auto-update failed · Run claude doctor`**

`Auto-update failed · Run claude doctor` is a red line in the Claude Code session footer. It means Claude Code tried to update itself in the background and the update didn't install. You can keep working without doing anything. Although the line suggests `claude doctor`, its `Last update attempt: failed (install_failed)` entry shows a date and no cause. Run `claude update` in your shell instead, either to finish the update or to see why it failed.